**Error processing and fix implementation**

Error processing and fix implementation are the two middle steps that Claude performs in the automated debugging workflow, a daily GitHub Action that monitors production. During error processing, Claude analyzes the fetched CloudWatch logs, removes duplicates and identifies the unique errors. During fix implementation, it attempts to fix each of those errors by modifying the appropriate code. The fixes are attempts, and they go into a pull request for review.